An old subsidiary's filing falls due each year around the time it was formed, but the compliance coordinator cannot find its formation paperwork. She notices that the tracker marks the filing as unconfirmed and wants to know why. The entity-compliance skill in Anthropic's claude-for-legal corporate-legal plugin calculates anniversary-based filing deadlines from the entity's `formation_date` in `compliance-tracker.yaml`. That field can be empty:

```yaml
formation_date: "[date or null]"
```

When `formation_date` is null, there is nothing to calculate from, so the skill has Claude set the status to `unknown` and flag the item for confirmation. In the tracker, `unknown` means no information, needing manual confirmation. The coordinator's task is to establish the formation date so that it can be recorded, and the skill says to confirm deadlines with the registered agent or Secretary of State before relying on them.